# Troubleshooting: a model request failed or stopped early in a Claude Code trace

**Applies to:** Claude Code distributed tracing over OpenTelemetry (beta), which records API calls as `claude_code.llm_request` spans.

**Symptom: a request failed, but the turn's root span shows no error.**
This is expected. Status `ERROR` is set by three spans when they record a failure: `llm_request`, `tool.execution`, and `hook`. Every other span, including the `claude_code.interaction` root, always finishes as `UNSET`. Open the child spans to find the failure.

**Symptom: you need the cause of a failed request.**
Check `success`, which is `true` or `false`. A failed request also has `status_code` with the HTTP status and `error` with the message. Claude Code v2.1.268 or later adds `error_class`, a short token such as `api_timeout` or `server_overload`.

**Symptom: the request ID covers only one of several tries.**
`request_id` is the API request ID of the final attempt, and `gen_ai.response.id` repeats it. `client_request_id`, the client-generated `x-client-request-id`, also belongs to the final attempt. The `attempt` attribute gives the total number of attempts. To see retries individually, read the span's `gen_ai.request.attempt` span events, each of which has `attempt` and `client_request_id`.

**Symptom: the response ended sooner than expected.**
Look at `stop_reason`, the value from the API response. Examples are `end_turn`, `tool_use`, `max_tokens`, `stop_sequence`, `pause_turn`, and `refusal`. The same value appears inside a string array as `gen_ai.response.finish_reasons`. For a refused request, Claude Code v2.1.341 or later sets `refusal_category` when a category is available.